Kilo by Anaconda, the AI coding agent listed on the Claude marketplace, names "Audit and cost control" among its features. The listing makes two claims under that heading. Users can see what the agent changed and why it made those changes, and they can track spend broken down by team.